Application state and mutable list endpoints are two of the five kinds of things that were bound in practice to the lifetime of a Model Context Protocol (MCP) session. The other three are the negotiated capabilities and protocol version, the intermediate state of elicitation and sampling, and resource subscriptions, and these three are left to other SEPs. The proposal that draws up this five-part list and takes on only the first two is SEP-2567, created on 2026-03-11.